# Runbook: An Unattended Latency Search on a Claude API Workload

This runbook applies when the user has approved a measured latency search (many latency changes weighed on an eval) and is away while it runs. The search chooses two results: the fastest eligible configuration at no more than today's cost per task, and the fastest within the cost limit.

1. **Watch for an ending.** Searching stops when the target is met, when budget or time is down to what was held back, or when the plan is done. Done means that every lever in the plan has a measurement and that both the sweep (model, effort and thinking together) and the combinations of other changes have run.
2. **Run the closing stages anyway.** All three endings still lead through every stage from choosing the two results to the final re-run.
3. **Find the shares.** With the results chosen, take each kept change out once to see what it contributes.
4. **Start the final re-run.** One fresh full pass holds the baseline (the current setup), each result, and at most two of each result's ties. Use the tasks set aside from the eval if there are any. This pass supplies the reported numbers.
5. **Replace a failure.** If a result misses the quality bar in that pass, or breaks the limit placed on the second wait, take the next in its tied set or the next eligible configuration, and re-run that one.
6. **Leave the changes for review.** Trial settings stay in the test runner or behind a flag throughout. Because the user is away, each change of the chosen result becomes its own patch file. Nothing is committed until the user says so.